**Making sure the first Claude API call is traced in C#**

To decide where OpenTelemetry setup belongs in a C# application that uses the Anthropic SDK, find the earliest SDK call whose span you want to see. Setup has to run ahead of that call. The step in question is registering the tracer provider, the component that collects spans, which is built with `Sdk.CreateTracerProviderBuilder()` and subscribed to the SDK through `AddSource("com.anthropic.sdk.csharp*")`. If every Claude API call made through the SDK should be traced, build that provider before any of them runs.